How can a team follow both its caching rates and its Claude API rate limit usage across a period of time? Monitoring of these two measures was added to the Console on September 5, 2025. The place to look was the Console Usage page, where Anthropic launched the feature under the name rate limit charts.